**Who applies the edits and rebuilds the report in the hill-climbing loop: the main session or helpers?**

*I was planning one subagent for edits, one for reporting and one for analysis in `/claude-api hillclimb`. Overkill?*

Two of those three shouldn't exist. The analyzer is the only subagent this eval loop uses, and the quick work belongs to the main session.

Before the run, the main session applies the round's change and writes `vN/change.*`. It then launches the eval runner as a background `Bash` call and can spawn the analyzer while waiting, when that is useful. After the runner exits and its output has been verified on disk, the main session regenerates `report.html` with the report builder, in its full or lite form, gives the user the score and the path, and picks the next change.